Overnight, a brewery's batch-planning agent stalled. It runs on the company's own servers, a worker had picked up the job and failed it, and by morning the session showed `idle` with nothing done. The on-call developer's habit was to abandon such sessions and start over.

Claude Managed Agents (beta) offers a retry for this case. When a session uses a self-hosted environment and its worker fails the work item it claimed, for example with a memory-store mount error, the session sits `idle`. Sending `user.interrupt` re-queues that work, and the next worker claim tries it again. With the Python SDK:

```python
client.beta.sessions.events.send(
    session.id,
    events=[{"type": "user.interrupt"}],
)
```

This is an exception. Ordinarily, interrupting a thread that is idle with `end_turn` or `budget_reached` has no effect.